Marek clones a colleague's Rust project, sets no Anthropic variables at all, runs it, and is surprised that its calls to the Claude API succeed. He logged in with a terminal command weeks ago and forgot about it.

The credential came from the active profile (`credentials::profiles::ConfigDir::active_profile`), the third and last step of the Anthropic Rust SDK's credential search. The builder's `build` method runs that search when `ANTHROPIC_API_KEY` and `ANTHROPIC_AUTH_TOKEN` are both unset. It first checks for a profile named by `ANTHROPIC_PROFILE`, then for a workload identity described by environment variables. Marek had neither, so `build` settled on the active profile, where `ant auth login` from Anthropic's command-line tool `ant` saves a login by default.

To use another credential, Marek can set `ANTHROPIC_PROFILE`, which ranks earlier, or set a credential on the builder, which skips the search entirely.